**`font-size: 0.875rem`, the resize control of the Claude button**

`font-size: 0.875rem` is the one line to edit when resizing the sign-in or Linked billing button of Claude Platform OAuth (beta). The size within the `font` line above it stays as supplied.

```css
font: 500 0.875rem/1.4286 ui-sans-serif, system-ui, -apple-system, "Segoe UI",
  Roboto, "Helvetica Neue", Arial, sans-serif;
font-size: 0.875rem;
```

Height, padding, corner radius, logo and gap follow the new value, because each is written as `calc(Nem / 14)`, where N is its pixel size at 14-pixel text. The 1-pixel border and the focus outline keep their sizes.